Dmitri has logs from thousands of Claude API calls, each with elapsed seconds and an output token count. He has been dividing tokens by total seconds, which mixes the wait before the first word into the writing speed.

A better method is to fit each call's seconds against its output tokens as a straight line: seconds = a + b per 100 output tokens. The slope b, the extra time for extra tokens, gives output tokens per second (OTPS). The remainder a is the fixed time every call takes, roughly time to first token (TTFT) plus network time. In Python, once `a` and `b` are fitted:

```python
otps = round(100 / b)
from_calls = calls * a       # calls per task
from_tokens = out * b / 100  # output tokens per task
```

Fitted this way in the Claude Cookbook (November 2, 2026), Opus 5.5 at medium effort wrote 153 tokens a second.